Capability restrictions, one of the tool controls in Anthropic's Zero Trust for AI Agents guide, limit what a permitted tool can do. An email tool might be restricted to reading, with sending requiring separate authorization. A database tool might permit queries but prohibit schema changes. In larger enterprise services such as Active Directory, the guide says these limits typically take the form of role-based access controls (RBAC) on the provisioned account.